**Q: Has Claude Fable 5.2 actually outscored Claude Opus 5.5 on agentic coding anywhere, and at what price?**

It did on Anthropic's internal agentic-coding benchmark, with both models at `medium` effort, which is the default for Claude Opus 5.5. Claude Fable 5.2 scored 88.9% and cost $1.34 USD per attempt. Opus 5.5 scored 86.6% and cost $0.84 USD per attempt. The difference is 2.3 points for 50 cents more on each attempt.

Keep two details in mind when you quote this. The Fable 5.2 score comes from a single run. Also, these costs are per attempt, not per solved task, so convert your own results to cost per completed task before deciding between the two models.